Competitor ad research in Claude can draw on the Meta Ad Library, which covers Facebook and Instagram, as well as Google Ads Transparency Center, TikTok Ad Library and LinkedIn Ad Library. Searches of these public libraries run through Markifact. The skill meant for this work is called ad-library, and it ships in the Claude marketplace plugin Ad Library by Markifact.